An IT technician keeps a list of the software on staff laptops. The finance team has started stamping invoices APPROVED with a Claude plugin, and he needs to record which package does the work, how it is launched, and whether he must install it by hand on each machine.

The plugin is PDF Viewer (`pdf-viewer`), from Anthropic's knowledge-work-plugins repository on GitHub. Its PDF viewer and annotator is an MCP server with this package name:

```
@modelcontextprotocol/server-pdf
```

It runs over local stdio, meaning standard input and output on the same machine, and it is started via `npx`. The package is auto-installed, so the technician has no separate manual installation of the server to carry out. His entry can read: `@modelcontextprotocol/server-pdf`, local stdio via `npx`, auto-installed. He should also confirm that each laptop has Node.js 18 or later, which the plugin requires.